**Writing error handling for the call that marks customers ZDR-eligible. Which statuses do I retry, and which need a human?**

For the beta user profile update on Claude Platform that sets the zero data retention (ZDR) mark `efs_edc_20261119`, retry on `503`. It means that Anthropic couldn't check your access.

A `400` needs a fix. Its causes include an `elst_` eligibility list ID that isn't a published version or has been retired, and an organization without access to the list.

A `403` has two meanings. Either the credential lacks the role it needs (developer or higher), or your organization can't mark end customers. In the second case, check that your company accepted the Platform Zero Data Retention terms and that the credential belongs to the organization that serves your end customers.